Asynchronous memory writing is the practice of letting an agent in a separate thread or process read a commerce conversation and update the memory store, instead of having the user-facing agent do it. Anthropic's September 2, 2026 post "A guide to the anatomy of effective commerce agents" reports two results for it: the approach adds nothing to the conversation's latency, and it achieved 13% higher fact recall on Anthropic's internal commerce memory eval suite.